**Q: I assumed forcing SSO in Claude was one switch for the whole company. Can I just flip it on early, before a domain has a provider?**

Doing that would lock people out. In Claude centralized management, a domain that requires SSO but has no identity provider (a connected SSO application) blocks its users from signing in. The requirement is also set per domain, with two settings: **Require SSO for Claude** and **Require SSO for Console**. Turn each on as needed, after routing the domain to an identity provider through the **SSO sign-in at** column on the **Domains** page. These steps come from setting up multiple identity providers, a beta for parent organizations enrolled in centralized management on Enterprise plans and Claude Platform.